`POST https://api.zoom.us/v2/chat/users/me/messages` is the Zoom Team Chat API endpoint that the `build-zoom-team-chat-app` skill uses to send a message as a user. The skill belongs to the partner-built Zoom plugin in Anthropic's knowledge-work-plugins repository. Its example first obtains an OAuth access token, then sends a JSON body with `message` and `to_channel`, the channel ID. The sample response holds the message `id` and a `date_time`.

```javascript
const accessToken = await getOAuthToken();

const response = await fetch('https://api.zoom.us/v2/chat/users/me/messages', {
  method: 'POST',
  headers: {
    'Authorization': `Bearer ${accessToken}`,
    'Content-Type': 'application/json'
  },
  body: JSON.stringify({
    message: 'Hello from CI/CD pipeline!',
    to_channel: 'CHANNEL_ID'
  })
});

const data = await response.json();
// { "id": "msg_abc123", "date_time": "2024-01-15T10:30:00Z" }
```